**Coverage of the Zoom plugin's Scheduler reference**

The Scheduler reference in the partner-built Zoom plugin for Claude lists 21 endpoint operations for the Zoom Scheduler API, spread over 13 path templates and grouped under 9 tags. Its tag index gives these operation counts:

| Tag | Operations |
|---|---|
| analytics | 1 |
| availability | 5 |
| Routing Forms | 1 |
| scheduled events | 5 |
| schedules | 5 |
| scheduling links | 1 |
| shares | 1 |
| team | 1 |
| users | 1 |